**When Claude Code's transcript-share follow-up is never shown**

The transcript-share follow-up is the optional Claude Code question, shown after the session rating prompt, that asks whether Anthropic can look at the session transcript. Three conditions suppress it entirely. It never appears for organizations with zero data retention. It never appears where organization policy has disabled product feedback. It also never appears where `CLAUDE_CODE_DISABLE_NONESSENTIAL_TRAFFIC` is set. Any one of these conditions is enough.